**Q: How are those big-number boxes at the top of the S&P Global funding-digest slide styled? Can one be highlighted if the number is wild?**

Those boxes are the stat cards. In the funding-digest skill of the S&P Global plugin (anthropics/financial-services repository), each card has an `F5F5F5` (very light gray) fill and a thin `D0D0D0` (light gray) border, with no shadow and no color fill.

A highlight is allowed, but a restrained one. When a stat is surprising or extreme, for example 3x normal volume or a record deal, a small colored dot or underline may be placed next to that single number. In every other case the cards stay fully monochrome.